Kenji administers a university lab's LLM gateway and gave a model the friendly alias `lab-default`. In the logs he notices that Claude Code requests for that alias include a field about thinking, yet he finds no beta header that seems to go with it. He wonders whether his gateway dropped one.

Nothing was dropped. The field belongs to adaptive reasoning, which uses no beta header. Claude Code sends it in the request body:

```
thinking: {"type": "adaptive"}
```

Claude Code includes this field for Claude Opus 4.6, Claude Sonnet 4.6, Claude Haiku 5.5, Claude Fable 5 and later models. It also sends it for model names it doesn't recognize, and gateway aliases fall into that group. Claude Code treats an unrecognized name as a current model, which is why `lab-default` receives the field. Kenji should expect it on any alias that Claude Code doesn't recognize.